A museum's audio-guide chatbot uses Claude, and a judge model grades its answers against expected values that a volunteer typed in. The baseline has several low scores, and the developer plans to start rewriting prompts to fix them.

First comes a spot-check of the grading. For a handful of the lowest-scoring baseline cases, she reads three things: the chatbot's actual output, the judge's reasoning, and the expected value. She asks whether the judge graded fairly and whether the ground truth is correct. If the volunteer mistyped a painting's date, the chatbot may be failing for giving the right answer. A wrong rubric or wrong expected value sends every round of hill-climbing, the repeated edit-and-rerun loop, chasing a harness fix for what is really a measurement error. The check happens before round 1.